Before a single user profile can go through approval for your whole application under Enterprise Frontier Safeguards (EFS) on Claude Platform, your organization has to be set up. Teams that have already finished this can move on to the user profile. Anyone still working through organization setup will reach a step that concerns the workspace, and the tool to use for that step is the Claude Console.